Compared with the computer use tool, Claude Platform's browser use tool works at the level of the webpage. Its member tools read the page itself and act on it, and no full desktop environment is needed. For that reason it fits better when a task stays inside webpages. The computer use tool, by contrast, gives Claude screenshots plus mouse and keyboard control for interacting with a desktop environment.